A finance analyst asks Claude.AI for a spreadsheet of quarterly figures, receives an Excel file, and wonders how a chat assistant produced a real workbook instead of a block of text. Anthropic explained the mechanism in its September 29, 2025 article "Building agents with the Claude Agent SDK." The file creation feature in Claude.AI, recently launched at that time, relies entirely on code generation. Claude writes Python scripts, and those scripts create the Excel spreadsheets, PowerPoint presentations and Word documents. Anthropic said this approach ensures "consistent formatting and complex functionality that would be difficult to achieve any other way." The article used the feature to illustrate a design question for agent builders: which tasks would benefit from being expressed as code? Its reasoning was that code is precise, composable and reusable, which suits complex operations that must run reliably.